Consider a document assistant built on Claude that sends messages, lets the model think before answering, cites its material, returns structured results and caches a long prompt. Each of those needs maps to a feature available on Amazon Bedrock's `bedrock-runtime` endpoint: the Messages API, thinking, citations, structured outputs and prompt caching. The caching must be set up with explicit cache breakpoints, as the automatic form is unavailable there.